Cowork's OpenTelemetry (OTEL) logging and Claude Code monitoring overlap with the session endpoints of Anthropic's Compliance API, yet each side answers a different need. They differ in three ways. The unit of data is the individual event for OTEL and the whole session transcript for the Compliance API. The timing is live for OTEL, which streams as activity occurs, and after the fact for the Compliance API. The location differs as well: OTEL sends telemetry to infrastructure you run, while Compliance API transcripts are retained by Anthropic and retrieved from there.